**Does a format for Claude have to be JSON, or can I make up my own layout? I want release summaries that always have the same parts.**

Your own layout works. A prompt to Claude can define the output format with JSON, XML, or a custom template. What matters is precision: define the format exactly, so that Claude follows every formatting element you require. For release summaries, a custom template in the user turn could look like this:

```text
Summarize this release. Structure the summary like this:

Version: 0.0.0
Headline: One sentence.
Changes:
- Change description.
...
```

Put each required label and section in the template. If you later need JSON that follows a schema, switch to structured outputs, unless you need more flexibility than a schema allows.